Cyclists plan multi-day tours by chatting back and forth with a route planner built on the Claude API in C#. Dozens of chats run at once, and the developer has been matching traced calls to riders by comparing timestamps.

A conversation ID in the Anthropic C# SDK's OpenTelemetry tracing labels the calls that belong to one conversation. It is the `ConversationId` value of the `OpenTelemetryRequest` option, and `WithOptions` applies it by returning a derived client:

```csharp
var conversation = client.WithOptions(options => options with
{
    OpenTelemetryRequest = new() { ConversationId = "conv_42" },
});
var message = await conversation.Messages.Create(parameters);
```

Here `client` is the existing `AnthropicClient` and `parameters` is the message request. The detail to watch is the last line: the calls of that rider's chat are made on `conversation`, the derived client. A second rider's chat gets its own derived client with a different ID.